The `procedure-coding` skill in Anthropic's anthropics/healthcare repository sets a rule for evaluation and management (E/M) coding, which covers the visit itself: office, emergency, observation, inpatient or consultation. Claude assigns one E/M code per encounter unless a separately identifiable service is documented. The skill adds that when the visit is for ongoing management of a single serious or complex chronic condition, the complexity add-on may apply alongside the office E/M code.